**Claude Fable 5.2 undercuts Claude Fable 5 on three prices**

Claude Fable 5.2 costs less on Claude Platform than Claude Fable 5 for input tokens, output tokens and prompt cache reads alike. In USD per million tokens:

- Input is $8, where Claude Fable 5 charges $10.
- Output is $40, where Claude Fable 5 charges $50.
- Prompt cache reads are $0.20, where Claude Fable 5 charges $1.

The cache-read figure belongs to the model: $0.20 is the Claude Fable 5.2 rate and should not be assumed for other Claude models.